A finished Privacy Impact Assessment (PIA) from Anthropic's claude-for-legal privacy-legal plugin comes with a list of conditions, named owners and a consistency check against the privacy policy, and it is routed for sign-off. Getting there involves confirming that a PIA is needed at all and putting intake questions to the product team. The trigger, structure, depth and sign-off rules are read first from `~/.claude/plugins/config/claude-for-legal/privacy-legal/CLAUDE.md`. These steps make up the workflow of the `pia-generation` skill.